Sixty requests per minute is the total that one Claude Enterprise organization can spend across all Plugins API calls that create, change, or delete something. A script that changes the served version of many Plugins draws on the same allowance as the organization's other create, change, and delete calls in that minute. The limit is counted per organization, and it is the rate limit that applies to the Update Plugin endpoint, `POST /v1/organizations/plugins/{plugin_id}`.